How far Claude's access reaches in Slack depends on where a Bundle, Claude Tag's named set of access, is attached. Workspace attachment makes it usable throughout the workspace, covering private channels as well as public ones. Channel attachment makes it usable in the chosen channel. Either kind of attachment has the same name in the beta Claude Tag API, which is limited to Claude Enterprise organizations: it is a Bundle target.